**Rust SDK: how do I get the Admin API methods?**

*I want to register a bucket for Enterprise Frontier Safeguards customer-owned storage from Rust. I already depend on the `anthropic` crate, so shouldn't the admin calls just be there?*

They need to be turned on first. The Anthropic Rust SDK puts its Admin API methods behind the `admin` feature, which you enable with Cargo:

```bash
cargo add anthropic --features admin
```

Do this before writing the setup code for customer-owned storage, the Enterprise Frontier Safeguards (EFS, in beta) feature that keeps a workspace's Sealed Safety Data in a bucket in your own cloud account. Then authenticate by setting `ANTHROPIC_AUTH_TOKEN` to an access token with the `org:admin` scope, from an account with the admin role, and unsetting `ANTHROPIC_API_KEY`.